Spending by category is covered by five tools when Claude works with a user's personal finance data. Monthly spending appears in `get-categories-monthly-spent` and `get-category-monthly-spent`, key metrics in `get-categories-aggregated-key-metrics` and `get-category-key-metrics`, and the categories themselves in `get-categories`. These are the spending category tools of the Copilot Money connector, which links the Copilot Money app to Claude and currently views data without changing it.